**Q: Proxy side is finished. Our Claude Enterprise MCP tunnel install could fit more than one situation, so how do I pick the next step?**

Take the first case in this order that applies to the install:

1. **Failed setup:** Run setup again.
2. **New install begun with the steps to add a cluster or host:** Resume those steps where you stopped.
3. **Other new install:** Follow the Helm or Docker Compose setup from its start, or from where you stopped.
4. **Running stack:** Apply the change.

Cases 2 and 3 end in those procedures. Case 1, as soon as setup passes, and case 4 continue: revoke any setup token, check the tunnel's certificate authorities, and run the tunnel client's `doctor` check to confirm that the client uses the forward proxy.